Keeping the local Microsoft 365 connector's refresh token inside the OS identity broker means preventing any browser sign-in, and in Claude Desktop on 3P that is done by setting `microsoftAuthBroker` to `required`. Check versions across the fleet first. A device older than Claude Desktop 1.49585.0 treats the value as `disabled` and signs in only through the browser, the opposite of the intent, so all receiving devices must be at that version or later. Linux devices cannot use this setting because no broker exists there.